To keep version drift under control in an Electron app that uses the Zoom Meeting SDK, a team is advised to fix its dependencies at tested versions and to document compatibility. In practice that means pinning tested Electron and SDK versions and maintaining a compatibility matrix within the project docs. Both recommendations come from the Version Drift page of the partner-built Zoom plugin for Claude (anthropics/knowledge-work-plugins on GitHub), where they are steps 1 and 2 of a four-step control strategy.